Thirty new blocks sounds like more than a 20-block search can cross, yet a turn that adds that many through parallel tool calls alone can still hit the prompt cache on the Claude API. Say the turn holds 15 calls in a row followed by their 15 results in a row. The calls use one position and the results use another, two in total. This is how the lookback window of Claude prompt caching treats runs of consecutive `tool_use` blocks and runs of consecutive `tool_result` blocks on the Claude API.